A recommendation is strong and defensible when one option stays in first place no matter which reasonable set of criterion weights is applied, and a trade-study memo should say so in plain terms when that happens. Establishing it requires recalculating the ranking for every weighting across the plausible range. That procedure is the first check of the sensitivity analysis in trade-study-report, a skill of the Claude for Manufacturing plugin.